The retail boutique example for the content-strategy skill in Anthropic's Small Business plugin schedules seasonal content before each season arrives. For the sample shop's July–August slowdown, it plans clearance content for May/June with a "Summer refresh" angle for lighter pieces, and it suggests considering a flash sale in early July to drive traffic during the slow season. For the November–December peak, it positions leather jackets as holiday gifts and places gift guides in October.